Enabling the body idle timeout through Claude Code server-managed settings, the configuration that Claude for Teams and Claude for Enterprise organizations deliver from Anthropic's servers, needs no user approval on v2.1.248 or later. The delivered value decides: a truthy one merely switches the timeout on and applies unprompted, while a different non-empty value opens the approval dialog wherever Claude Code asks for approval. Earlier releases prompted for every non-empty value, truthy ones included. The environment variable that controls this is `API_FORCE_IDLE_TIMEOUT`.